**Settings file or `.env`: which one wins for risk detection when self-hosted Claude Managed Agents runs on Docker Compose?**

The `.env` file wins. If it contains a `CMA_RISK_DETECTION__SERVE` line, that line overrides the `serve` value under `risk_detection` in the settings file, so writing `serve: false` there isn't enough.

To make the file's value apply, delete the `CMA_RISK_DETECTION__SERVE` line from `.env` and then follow the Docker Compose restart step. Before you do, resume any paused agents that you still want to run. Once the feature is off on the server, the console can't resume them.